**One export for Linux, bootstrap servers, the admin console, and unmanaged devices**

Four different needs in a Claude Desktop on 3P (third-party inference) deployment are met by the same file. A bootstrap server returns it as its response body. Linux uses it as the configuration file. The Enterprise Admin Console accepts it as an import. A user whose device has no MDM loads it through **Import configuration…**. Because it contains the API key unencrypted, it deserves the same care as the key. In the in-app configuration window, this file comes from the **Export** menu entry **JSON config**.